**Dashboards and animations made in Claude**

Anyone on a paid plan who needs a dashboard where every chart displays its last refresh time is looking for Claude Data. Someone who needs motion instead, such as a product walkthrough, an animated chart or an explainer saved as an MP4, is looking for Claude Motion, a beta feature offered on Team and Enterprise plans. These two are artifact types that open beside the chat, and in Enterprise organizations an Owner selects which types are enabled.